On a web team that works almost entirely in Node.js, Kwame has inherited a Python helper called `utils.py` that crashes now and then. He would like Claude to fix it, driven from the language he knows.

The TypeScript Claude Agent SDK fits. It needs Node.js 18.14+, the `@anthropic-ai/claude-agent-sdk` package and `ANTHROPIC_API_KEY` set in the shell. The smallest agent imports `query`, the function that starts the agent's work loop, and reads its messages with `for await`:

```typescript
import { query } from "@anthropic-ai/claude-agent-sdk";

for await (const message of query({
  prompt: "Review utils.py for bugs that would cause crashes. Fix any issues you find.",
  options: {
    allowedTools: ["Read", "Glob"],
    permissionMode: "acceptEdits"
  }
})) {
  if (message.type === "result") {
    console.log(`Done: ${message.subtype}`);
  }
}
```

`allowedTools` pre-approves `Read` and `Glob`, and `permissionMode: "acceptEdits"` auto-approves file edits. The loop uses top-level `await`, so Kwame sets `"type": "module"` in a new project's `package.json`. In an existing CommonJS project he names the script `agent.mts` instead of `agent.ts`.